The `exp` field in a Zoom Cobrowse SDK JSON Web Token (JWT) is the token's expiration timestamp, written as an epoch value, and it is required. The get-started guide in the Zoom plugin for Claude gives it both a floor and a ceiling. The minimum is 30 minutes, and the maximum is 48 hours.